`fallbacks` (`Fallbacks` in C# and Go) is the Messages API setting that configures server-side fallback, a beta feature for retrying requests that Claude Opus 5.6 refuses. It works on a supported platform when the request sends the `server-side-fallback-2026-07-01` beta header. The setting takes either a list of permitted models (`claude-opus-5-5`, `claude-opus-5`, `claude-opus-4-8`) or the value `"default"`. Under `"default"`, the category of the refusal determines the retry model, and a category that lacks a default model leaves the refusal standing.